**Onboarding sheet for a Windows developer: from an empty machine to an MCP tunnel CA**

This sheet covers the first half of the MCP tunnels quickstart on Claude Platform, using PowerShell. An MCP tunnel lets Claude call a private MCP server. The feature is in research preview, so access has to be requested at https://claude.com/form/mcp-tunnels.

**1. Check the machine.** It needs Docker, Docker Compose and outbound internet access. Windows also needs a separate installation of OpenSSL 1.1.1 or later, with the `openssl` binary on the `PATH`; macOS and most Linux distributions already include OpenSSL. Your Claude Console role must be able to manage MCP tunnels.

**2. Create the tunnel.** Open `platform.claude.com/workspaces/default/resources/mcp-tunnels`. A tunnel belongs to a single workspace, so choose the right one in the sidebar's workspace picker, click **New tunnel** and enter a name. Keep **Set up programmatic access** switched off, because the quickstart provisions credentials manually.

**3. Store the two Connection values.** Open the new tunnel, copy the Domain, and click the eye icon to copy the Token.

```powershell
New-Item -ItemType Directory -Force -Path mcp-tunnel/config, mcp-tunnel/data | Out-Null
Set-Location mcp-tunnel
$env:TUNNEL_DOMAIN = "YOUR_TUNNEL_DOMAIN_HERE"
$env:TUNNEL_TOKEN  = "eyJ..."
```

A Domain has the form `abcd1234.tunnel.anthropic.com`.

**4. Generate the certificate authority (CA).** This CA later signs the certificate used by the tunnel's proxy container. PowerShell continues lines with a backtick:

```powershell
openssl req -x509 -newkey rsa:2048 -nodes `
  -keyout data/ca.key -out data/ca.crt `
  -days 3650 -subj "/CN=mcp-tunnel-ca" `
  -addext "basicConstraints=critical,CA:TRUE" `
  -addext "keyUsage=critical,keyCertSign,cRLSign" `
  -addext "subjectKeyIdentifier=hash"
```

The command writes an RSA 2048 key to `data/ca.key` and a certificate valid for 3650 days to `data/ca.crt`.